Each quarter an executive assistant copies results into a slide template and then corrects fonts and colors by hand. He asks the company's developer whether Claude could produce the deck already in the corporate look.

The Claude Cookbook custom skills tutorial (October 15, 2025) does this on the Claude API by pairing two skills, which are packages of expertise for Claude. One is a custom brand guidelines skill that the company uploads, and the other is Anthropic's pre-built `pptx` skill for PowerPoint. The prompt spells out each slide and tells Claude to apply the brand standards. In the Python SDK's beta Messages call, `client` is an `Anthropic` client and `brand_skill_id` comes from the upload:

```python
response = client.beta.messages.create(
    model="claude-sonnet-5-5",
    max_tokens=4096,
    container={
        "skills": [
            {"type": "custom", "skill_id": brand_skill_id, "version": "latest"},
            {"type": "anthropic", "skill_id": "pptx", "version": "latest"},
        ]
    },
    tools=[{"type": "code_execution_20250825", "name": "code_execution"}],
    messages=[
        {
            "role": "user",
            "content": """Create a 3-slide PowerPoint presentation following Acme Corporation brand guidelines:
Slide 1: Title slide for "Q4 2025 Results"
Slide 2: Revenue Overview with a chart showing Q1-Q4 growth
Slide 3: Key Achievements (3 bullet points)
Apply all brand colors, fonts, and formatting standards.
""",
        }
    ],
    betas=["code-execution-2025-08-25", "files-api-2025-04-14", "skills-2025-10-02"],
)
```